Jonah sells vintage records online, and most of his earnings sit in PayPal, with a bit more in Venmo from weekend market sales. He would like to spend that balance on Claude to write his product listings.

Neither service will work for this. Anthropic does not accept third-party payment processors such as PayPal or Venmo, and a transaction attempted with an unsupported payment method will likely be declined.

Jonah should pay with a credit card or a debit card, both of which Anthropic accepts for all Claude purchases. ACH bank transfers are also accepted, but for API accounts on monthly invoicing. Before paying by card, he should confirm that it has enough funds for the full purchase amount and that its billing address matches the address his bank has on file, since either problem can also cause a decline.